**Q: Quick one: are Claude Managed Agents cloud sandboxes HIPAA eligible, or does that vary by which piece of Managed Agents I use?**

They aren't eligible, and it doesn't vary. Claude Managed Agents, currently in beta, is not eligible for HIPAA, and that status extends to all of its sub-features. Cloud sandboxes (`type: cloud` environments, which give each session an isolated Linux container) are one of those sub-features. The status applies to the `/v1/agents`, `/v1/sessions` and `/v1/environments` endpoints. Keep it separate from zero data retention (ZDR), which has one exception for self-hosted Managed Agents under Legacy ZDR. The HIPAA status comes with no exception of that kind.